A CSV of wallets may spell its networks `tezos` or `Ethereum`, while Tres Finance expects a value from its `ParentPlatform` enum. To bridge the gap, Claude converts such lowercase or mixed-case names to uppercase and picks the closest valid enum value by fuzzy matching. The preview then carries a warning banner reporting what was normalised, and the user is asked to confirm. This is the network name normalisation rule of `tres-wallets-upload`, the wallet onboarding skill of the TRES Finance plugin for Claude Code.